**Q: I keep seeing a "deal-sourcing" skill mentioned in Anthropic's finance repo. What does it actually do?**

It is a private equity (PE) workflow for finding companies to invest in and making first contact with them. The skill is a set of instructions for Claude, stored at `plugins/vertical-plugins/private-equity/skills/deal-sourcing/SKILL.md` in the GitHub repository anthropics/financial-services, inside the private-equity vertical plugin. It covers three jobs: discovering target companies, checking the firm's CRM (its record of contacts and relationships) for existing ties to those companies, and drafting personalized outreach emails to founders. Its description says to use it when you are sourcing new deals, prospecting companies in a sector, or reaching out to founders.